A music composition student keeps losing her Claude tab among dozens of open browser windows and would prefer a separate program on her computer. She owns an older Mac laptop and also uses a Windows PC at home, and she isn't sure that either can run one.

Claude for Desktop is the desktop application available to Claude for Education users, for macOS and Windows. On a Mac it requires macOS 11 (Big Sur) or higher. On a PC it requires Windows 10 or higher. She should check each machine's operating system version first.

To install it, she visits the Claude downloads page and follows the installation instructions. Afterwards she launches it from the Applications folder on the Mac or from the Start menu on Windows. If a machine falls short of the requirement, claude.ai works in any web browser with her university email.